**Q: So I'm going through a chat export and some human messages have a text block where `text` is just empty. Did my download break or something?**

Check whether `added_as_context` is true on that block. In exports from the Claude Compliance API's Get chat messages endpoint, that flag marks text added to a human message as context for the assistant and not typed by the user in the message box. The wording of the app's own notes for the assistant is not exported, so a block holding such a note arrives with an empty `text`.

Other added text is exported, and it can include content that the user or their app chose. Messages sent before 2026-10-09 differ: their notes are exported in full, and `added_as_context` is always false on them.